An estimator types her shop's margin and burden figures during setup. She wants a chance to catch a typo, and she does not want the numbers turning up on pages that describe the setup.

The `onboarding` skill of the Claude for Manufacturing plugin allows a typed commercial rate to be shown once, in the approval draft's internal rates section, headed *Commercial rates — internal, check these before you say yes*. That single showing exists so a typo can be caught.

The number must not appear in the sentence that asks for the yes, the confirmation after the write, the setup summary, the config profile page or the gaps list. Before sending, Claude is to check the reply for any typed rate number outside the draft's internal rates section and rewrite the reply if one is there.